After persuading three classmates to join Claude and send a message, a 22-year-old engineering student in Munich assumed she had no hope against people with huge audiences, since she thought the free Max plan months went to whoever recruited the most users. The Claude 4 Invite Contest did not work as a leaderboard. It was a drawing in which 10 winners were randomly selected each day, from May 27 to June 4. Her three qualifying referrals gave her three entries, one per unique new sign-up that sent at least one message. Someone with more entries had better odds, but selection stayed random. As a Free plan user aged 18 or older in Germany, she was eligible for the prize of four months of the Max plan.